At a regional retailer on the Claude Enterprise plan, the marketing lead has ten ready-made workflows for campaign briefs and ad copy. Tomás, the organization owner, doesn't want them cluttering the lists of accountants and warehouse planners who will never write an ad.

These workflows are skills, and provisioning a skill through **Organization settings > Plugins & skills** gives it to everyone. For a skill that matters to only one team, the recommended route is different: bundle it into a plugin and assign that plugin to the team's group. Enterprise plans offer this group assignment.

Tomás adds the ten skills to one plugin and assigns it to the marketing group. Members see the skills in chat (on the web and the "Chat" tab in Claude Desktop), in Claude Cowork, and in Claude Code in the terminal when signed in with their Claude account. People outside the group don't see them.